"Will I need this tool output again, or just the conclusion?" is the mental test used at Anthropic to decide whether work in Claude Code should go to a subagent, an agent with its own fresh context window that returns only a final report. Claude Code calls subagents automatically, but a user may want to request one explicitly. Anthropic's April 15, 2026 guide gives example prompts, including "Spin up a subagent to verify the result of this work based on the following spec file" and "Spin off a subagent to write the docs on this feature based on my git changes".